Ben keeps several git worktrees, extra checkouts of one repository, in a subfolder of his project, and he wanted to see them while setting up new Claude Code jobs instead of looking up each one in another terminal.

Agent view, the research-preview screen opened with `claude agents`, has a dispatch input at the bottom for describing new background sessions. In Claude Code v2.1.203, typing `@` in that input began also listing the registered git worktrees of the launch repository, the one agent view was opened from. The addition covered worktrees that live inside that repository's directory tree, which described Ben's subfolder but not a worktree stored elsewhere on disk.

A second change in v2.1.203 saved retyping. When he entered a command that isn't available in agent view, the typed text began staying in the input.